An IT administrator looks after a mix of Mac and Windows laptops and wants to deliver Claude Code configuration through each operating system's own mechanism. A colleague who launches Claude Code through the SDK has a separate puzzle: the earliest telemetry events arrive with no account details attached.

Claude Code 2.1.51 answered both. Managed settings can be set via a macOS plist or the Windows Registry, with details at https://code.claude.com/docs/en/settings#settings-files.

The colleague's gap came from a race condition in which early telemetry events lacked account metadata. Version 2.1.51 added three environment variables so that SDK callers can provide account info synchronously, which eliminates that race:

```
CLAUDE_CODE_ACCOUNT_UUID
CLAUDE_CODE_USER_EMAIL
CLAUDE_CODE_ORGANIZATION_UUID
```

He supplies the account info through these variables from his SDK caller.